**Q: If I upload a plugin with the Claude Enterprise Plugins API and don't say which marketplace it belongs to, where does it end up? Do I need to create something first?**

It goes to your organization's library marketplace, and you do not need to create it beforehand. A marketplace is a container of plugins. The library marketplace is the organization-owned one with the `manual` source (meaning its plugins are uploaded, not synchronized from Git) that receives uploads when no marketplace is named.

It is created the first time something is uploaded to it, so it does not exist before that first upload. The endpoint for uploading a new plugin is `POST /v1/organizations/plugins`, which accepts an Enterprise Admin API key with the `write:plugins` scope.